Monday morning, an e-commerce manager sees that purchases fell over the weekend and doesn't know at which step shoppers are leaving. She wants an answer she can verify before forwarding it to engineering.

With the Fullstory connector added to Claude, she can ask in plain terms where checkout is leaking. Fullstory's listing names this question, along with why a metric moved and how to reproduce a bug, as things to ask. Claude discovers the site's pages and elements, computes the metric or funnel (the sequence of steps users pass through), and opens the sessions behind the drop. Every answer links to Fullstory, and the listing says the work can be checked in 1 click, so she can open the underlying data before she sends the finding on.